An agent with repository access, credentials, or a path into internal systems can misuse them, and nobody wants to read each session history to find out. A team may also need advice on fixing a risk, or a way to halt an agent that repeatedly takes risky actions. On a self-hosted Claude Managed Agents server, all three needs point to risk detection, which surfaces misuse, recommends fixes, and can pause agents automatically.